**Q: The company I'm modeling files with the SEC but reports in euros. I assumed the 3-statement-model skill would convert everything to dollars first. Is that how it works?**

It isn't. The SEC filings reference in Anthropic's 3-statement-model skill (model-builder plugin, anthropics/financial-services) has the model adopt the filing's currency, non-USD filings included, so a euro filer gets a euro model. The choice is documented in the model's Assumptions tab.

The currency check comes before any data is extracted. The reference names three places to look: the cover page or header, the statement headers (wording such as "in thousands of U.S. dollars"), and Note 1, the Summary of Significant Accounting Policies.